The organization's retention policy sets the lifetime of the chat, file and project content that the Compliance API exposes for Claude Enterprise: content is kept for as long as that policy allows. A chat becomes hard-deleted in one of two ways, either through a delete made with the Compliance API itself or once the retention window has expired. In both cases the chat cannot be retrieved afterward.